Before connecting a cloud bucket so that Anthropic writes workspace data into it, an administrator may ask what legal footing the arrangement has. It rests on the organization's agreement with Anthropic, for example the Service Specific Terms, the Commercial Terms of Service, or the Internal use only terms. The product that those terms make available is Enterprise Frontier Safeguards (EFS), and it is still a beta.